**When does interim retention stay unchanged?**

Retention stays at its earlier level during the wait for a bucket selection when three things are true: the Claude Platform workspace already exists, it is on **Legacy ZDR**, and this is its first bucket. Anthropic then keeps no more of its data than it did on Legacy ZDR. Outside that case, a workspace using the Enterprise Frontier Safeguards beta might send Sealed Safety Data (encrypted prompts, responses, and model reasoning) to Anthropic-managed storage in the meantime, and an organization-level Legacy Zero Data Retention (ZDR) arrangement doesn't prevent it.